Mei's team builds everything off a branch called `develop`, and her reviewers prefer that pull requests appear only when someone asks for them. She has been closing unwanted ones by hand and rebasing Claude's branches afterward.

She can state the rules up front. In Claude Code's Projects, a public beta on Pro, Max, Ultra, Team, and Enterprise plans, Claude runs tasks in parallel threads. By default a cloud thread that changes code branches from the repository's default branch and can open a pull request on its own for a bug fix or another concrete change. To change when threads open pull requests or which branch they start from, say so in the task or in project instructions, the brief every new thread starts with. Mei adds to her instructions: "Start from `develop`. Open a pull request only when I ask."